Every click on your sign-in button should leave four items in the user's session when you push authorization requests in the Sign in with Claude beta: `state`, `nonce`, `code_verifier` and `request_uri`. In Python, one function posts JSON to `https://auth.claude.com/v1/oauth/par` with `httpx.post`, calls `response.raise_for_status()` so that an error never leads to a browser redirect, and ends like this:

```python
    return {
        "state": state,
        "nonce": nonce,
        "code_verifier": code_verifier,
        "request_uri": response.json()["request_uri"],  # valid for 600 seconds
    }
```

You write that function, `push_authorization_request()`, yourself and call it on each click.